# What can I edit or run myself? A guide by session type in Claude Desktop's Code tab

Where a Claude Code session runs determines what you can do by hand in the **Code** tab of Claude Desktop. In every case below, clicking a file's path in the chat opens it. Editing happens in the file pane.

**Local session.** The file pane edits files inside the session's working directory. Some files, such as `.mcp.json` and `.claude/settings.json`, are view-only, so open those in another app to change them. The integrated terminal is available. If the **Environment** card in the session details panel beside the chat shows **Instructions** and **Memory**, click them to view and edit the folder's `CLAUDE.md` and the auto memory on your computer, or use **Edit environment** for a saved local environment. That requires a Pro, Max, Ultra, Team, or Enterprise plan plus v18.19841.0 or later.

**SSH to a Linux machine.** Most text files are editable from v19.28495.1 onward, and the terminal is available.

**SSH to a macOS or Windows machine.** The file pane is view-only. With a Windows remote machine, the terminal can also be unavailable in some sessions; have Claude run the commands, or use `ssh` from your own terminal.

**WSL session.** Most text files are editable from v19.28495.1 onward. Some WSL sessions lack the terminal.

**SSH or WSL with a third-party provider.** The file pane is view-only.

**Cloud session.** The file pane is view-only.

In any SSH or WSL session, **Instructions** and **Memory** can both be viewed if the **Environment** card shows them. If one is view-only, ask Claude to change it. The same remedy applies to a view-only file pane: ask Claude to edit the file.